**How do I link Google Calendar to Claude, and how can I tell it worked?**

Connect it from the Connectors directory in claude.ai:

1. Go to https://claude.ai/customize/connectors.
2. Find **Google Calendar** and select it to open its page.
3. Select **Connect**, **Connect to Claude**, or **Add**. The label varies, so use whichever one the page shows.
4. Sign in to your Google account and grant the permissions requested.

To confirm, open your connectors list at https://claude.ai/customize/connectors/yours once you're back in Claude. A successful connection shows Google Calendar there without a **Connect** button.

On Team and Enterprise plans, an Owner or Primary Owner has to enable Google Calendar for the organization before it appears in your connector list.